**Can `pattern` force a closing tag to match the opening one with `\1`?**
*Also planning `\b` around keywords. This is for Claude structured outputs.*

Both are unsupported. In structured outputs (Claude responses constrained by a JSON Schema), `pattern` can't use backreferences like `\1`, word boundaries (`\b`, `\B`), lookahead or lookbehind assertions such as `(?=...)` and `(?!...)`, or complex `{n,m}` quantifiers with large ranges.

What remains available is full matching with `^...$` or partial matching, groups written `(...)`, the character classes `[]`, `.`, `\d`, `\w` and `\s`, and the quantifiers `*`, `+`, `?` and simple `{n,m}`. Keep the expression simple, because complex patterns might result in 400 errors, and check tag pairing in your own code. A few rules and limits vary on Claude 5.5 and earlier models.